Neutral feedback prompts and poll questions for a Discord community, along with follow-ups that can be interpreted, are the subject of one skill developed by Automations.app. Three practices are ruled out in its description: coercion, identity collection and fake engagement. Within the Claude marketplace plugin Discord Messages Skills by Automations.app, this skill goes by the name `discord-feedback-poll-design`.